# How to install Claude Desktop and open Claude Code

Claude Code does not need its own desktop program. It is the **Code** tab of the Claude Desktop app, which also contains chat and Cowork, the part of the app that handles longer agentic work. Installing Claude Desktop is therefore the way to get Claude Code on the desktop.

**Step 1: pick the download that matches your machine.**

| Machine | What to install |
|---|---|
| Mac with Intel or Apple Silicon | The macOS download, a universal build that covers both |
| Windows on an x64 processor | The standard Windows download |
| Windows 11 on an ARM64 processor | The standard Windows download |
| Windows 10 on an ARM64 processor | The separate ARM64 installer |
| Ubuntu or Debian | Claude for Linux (beta), through apt or a .deb package |

Two rows deserve a second look. On ARM64 hardware, the Windows version decides the installer: Windows 11 uses the standard download, and Windows 10 needs the ARM64 one. On Linux, the app is still in beta, and it is offered for Ubuntu and Debian.

**Step 2: launch Claude.** Open the app once the installation has finished.

**Step 3: sign in.**

**Step 4: click the Code tab.** This takes you to Claude Code. If you are looking at chat or Cowork instead, you are in the right app but in a different part of it, and clicking **Code** switches you over.